If a Claude API conversation has only as many turns as the application wants to preserve, nothing older is left to summarize, however many tokens it holds. A size check therefore needs a companion test on the turn count. Anthropic's Python example combines them, comparing `conversation_tokens` with a threshold and the 1-based `turn` with both the kept count and the number of scripted questions:

```python
if conversation_tokens > COMPACT_AT_TOKENS and KEEP_TURNS < turn < len(QUESTIONS):
```

That line triggers keep-tail compaction, the beta pattern (`compact-2026-09-04`) that summarizes older turns and keeps recent ones.